Gateway deployments of Claude Desktop on 3P that configure `inferenceGatewayOidc` and set the credential source to `"interactive"` continue to function: the app interprets that pair as `"external-idp"`. The pair is nonetheless deprecated, with no cutoff date announced. Migration should wait until all desktops across the fleet run a release that understands the newer value. At that point, the administrator replaces `"interactive"` with `"external-idp"` in the `inferenceCredentialKind` key.